Staff at a consulting firm were told that their personal Claude accounts on the company's email domain would be moved or shut off by a certain date. Rumor now says the plan was dropped, and the IT coordinator must answer a dozen worried messages.

She can confirm it in the Compliance API activity feed. The plan is a domain claim, made over personal accounts on verified domains. Its cancellation has a dedicated activity type:

```
GET /v1/compliance/activities?activity_types[]=domain_claim_cancelled
```

A `domain_claim_cancelled` activity (DomainClaimCancelled) records that a pending domain claim was cancelled before it took effect. The personal accounts on the claimed domains will therefore no longer be migrated or deactivated at its deadline. The `domain_claim_id` field, for example "dclm_01Ab...", identifies which claim was cancelled, so she can match it to the one announced.